**Are Lindy customers locked into Claude?**

They are not. Claude is the default model on Lindy, the platform for building AI agents, but customers can select alternative LLMs (large language models). In practice they rarely do. Luiz Scheidegger, Lindy's Head of Engineering, said in Anthropic's case study, "Almost no one overrides the default LLM," and added, "The vast majority of all model calls on the platform are for Claude." The case study presents this as what happened once customers had experienced the quality of Claude-powered agents.